Kwame, a freelance front-end developer, is making part of a toy shop's StoreConnect product page refresh by itself. He worries that the piece will lose track of its state when it reloads, and he would also like some content to render later than the rest.

In the StoreConnect Agent Skills plugin for Claude, these concerns belong to the `storeconnect-components` skill. It covers StoreConnect's reloadable Liquid components and storefront interactivity, where Liquid is what StoreConnect templates are written in. Two tags are central:

```liquid
{% component %}
{% context %}
```

The skill covers the `{% component %}` tag and its reload events, which is where Kwame's refreshing piece starts. For his worry about lost state, it covers `{% context %}` state that survives a reload. Lazy and deferred rendering, his third wish, is also among its topics.